Dev has written Node.js scripts for his school district's IT office but has never built a bot for Zoom. He would like something that teaches in order, starting from setup, and he has ten example projects in front of him.

The sample selection guide in the Zoom plugin for Claude's Team Chat samples reference points to Zoom's chatbot-nodejs-quickstart for developers who are new to Zoom chatbots, want a tutorial series or need step-by-step guidance. The reference rates it Beginner and labels it "Start here". It describes the project as an official tutorial series of 9 episodes running from setup to advanced features, covering topics such as handling events, slash commands, threaded replies and scheduling messages. Dev can find it at https://github.com/zoom/chatbot-nodejs-quickstart and work through the episodes in sequence.